Any assurance that the software in your self-hosted sandbox is what you meant to ship has to come from your own team. In Claude Managed Agents (beta), a compromise that enters the image through its supply chain cannot be detected from Anthropic's side. The cause is that Anthropic looks at neither the sandbox image nor the runtime, and so verifying the worker build is among the things it cannot do for you.